**Clearing a description, dropping a metadata key and enabling workflows at once**

A single request can blank an agent's description, remove its `team` metadata key and switch on dynamic workflows in the Claude Managed Agents beta. Each change uses a null, written `None` in Python, and the meaning depends on position: it clears a top-level `description`, deletes a key within `metadata`, and restores the default (on) for `workflows` within `multiagent`. With an SDK `client` and an existing `agent`, the method to call is `client.beta.agents.update`:

```python
client.beta.agents.update(agent.id, description=None, metadata={"team": None}, multiagent={"type": "multiagent_20261001", "workflows": None})
```